**Unfamiliar marketplaces in an unfiltered list**

An administrator who expects only company-run marketplaces may find extra entries when listing them with the Plugins API for Claude Enterprise. Those can be members' personal marketplaces, which `GET /v1/organizations/plugin_marketplaces` includes by default, most recently created first (descending `created_at`). A request may set `limit` anywhere between 1 and 1,000 and may filter on `source`. To drop the personal entries, set `owner_type` to `organization`, as this Python SDK call does; `user` selects the personal ones instead.

```python
client = anthropic.Anthropic()

ours = client.organization.plugin_marketplaces.list(owner_type="organization")
```